Default UI parity is the first thing to validate when a custom user interface built on the Zoom Meeting SDK for Android proves unstable. Two more checks accompany it: look again at event registration ordering before rendering operations, and add guards for null or late user stream references. The advice is from the Zoom plugin for Claude, found among the partner-built plugins in anthropics/knowledge-work-plugins, where the Android troubleshooting guide labels this problem "Custom UI instability."